**Claude's first engagement brief was decent, but it doesn't read like ours, and I can't tell which parts to double-check. Any fixes?**

There are two, one for each problem. For style, drop an example you like into the working folder that Claude Cowork is reading from, and Claude matches its structure and voice. For review, add this line to your prompt:

```
flag anything you're not confident about
```

The flags show you where to look first when you go through the draft. Both changes are small additions to the standard engagement survey setup in Claude Cowork: one is a file in the folder, and the other is a phrase in the prompt.